**Q: Executive summary contents for a datapack-builder data pack?**

The datapack-builder skill, in the investment-banking plugin of Anthropic's financial-services repository, specifies five parts in Step 6.1. It opens with a company overview of 2-3 sentences covering the business model, products or services, and geography. Key financial metrics follow in table format: revenue, EBITDA and growth rates. Next come 3-5 investment highlights, which are key strengths or opportunities, and then a brief note of notable risks or considerations. Transaction context is added if applicable. The skill's quality checks also require this summary to fit on one page.